**Briefing for teams preparing to configure the Commercial Counsel plugin**

This briefing covers what a legal team with a reporting structure should expect from the cold-start-interview skill, which sets up the Commercial Counsel plugin (`commercial-legal`) in Anthropic's claude-for-legal repository.

**Basic facts about the team.** Part 1 asks for the company name and entity type (a Delaware C-corp or an LLC, for instance), how big the contracts team is, and who the general counsel is or whoever the buck stops with. It also asks about workload: rough contract volume, the mix of vendor, customer, licensing and partnership agreements, whose paper is negotiated, and how long a typical deal takes to sign. Negotiation is described as light (minor redlines off a template), heavy (multiple rounds, lawyers on both sides) or effectively clickthrough.

**Lines of authority.** In-house teams are asked for their escalation matrix, their GC/CLO, and the point at which something goes to the business. Midsize and large firms are asked about approval chain, billing thresholds and who signs off above the user. Government lawyers describe the approval chain inside their agency or office, while legal aid offices and clinics describe who supervises and when a matter rises to the supervising attorney.

**Two passes for teams that both sell and buy.** The sales-side playbook comes first because it is usually the smaller surface. The purchasing side needs a second run:

```
/commercial-legal:cold-start-interview --side purchasing
```

The configuration will hold both, and the review skills will ask which side a contract is on if whose paper it is leaves that unclear.

**Document storage.** The skill tells Claude to explain how to connect anything that is missing. For Box, its example is Settings → Connectors → Add → Box → sign in within Claude Cowork, or adding the Box MCP to the config or via `/mcp` in Claude Code. Pasting documents remains the alternative.